**Q: I've built a few Claude Code plugin agents and have been keeping the frontmatter description to one line of ordinary prose. Is that what Anthropic's plugin-dev guidance wants, and are there other rules?**

That matches the first rule. The triggering guide in plugin-dev's agent-development skill sets three for an agent's `description:` field. It must be a single line of flat prose within the YAML scalar. It should name 2-4 trigger scenarios, phrased as noun phrases. And it should end with a pointer to the "When to invoke" section in the agent body, where the worked scenarios live. The guide's worked example follows all three:

```yaml
description: Use this agent when you need to review code. Typical triggers include user-requested review after a feature lands, proactive review of freshly-written code, and a pre-PR sanity check. See "When to invoke" in the agent body for worked scenarios.
```